Lars maintains developer laptops on a research network that cannot reach `api.anthropic.com`, and opening that domain is not an option for him. He wants Claude Code to read a handful of reference sites anyway, without being free to reach every site on the internet.

He needs two pieces of Claude Code configuration. The first disables the WebFetch domain safety check, the step in which the WebFetch tool sends a hostname to `api.anthropic.com` for comparison with Anthropic's safety blocklist. It goes in settings:

```json
{ "skipWebFetchPreflight": true }
```

With `skipWebFetchPreflight: true`, WebFetch attempts to retrieve any URL without consulting the blocklist. The second piece supplies the limit that Lars wants: `WebFetch` permission rules, which restrict the domains Claude can reach. The setting is the check's opt-out on every model provider, and `CLAUDE_CODE_DISABLE_NONESSENTIAL_TRAFFIC` is no substitute for it.